# Code review: a Claude Code custom subagent file

A pull request adds an agent markdown file that defines a custom subagent, an agent to which Claude Code can delegate frontend reviews. The submitted YAML frontmatter:

```yaml
---
name: frontend-security-accessibility-reviewer
description: "Use this agent when you need to review frontend code for accessibility..."
tools: Bash, Glob, Grep, Read, WebFetch, WebSearch
model: sonnet
color: blue
skills: accessibility-audit, performance-check
---
```

**On the approach: approved.** A subagent with preloaded skills is a good fit for isolated delegation that calls for specific expertise. It lets a frontend reviewer and a backend reviewer carry different skills, and it enforces standards in delegated work without depending on prompts.

**On `tools`: change requested.** This file supplies a `tools` list but leaves out `Skill`. Keep `Skill` in the list so that the subagent can still invoke skills that its `skills` field doesn't name:

```yaml
tools: Bash, Glob, Grep, Read, WebFetch, WebSearch, Skill
```

**On `skills`: please verify.** Both `accessibility-audit` and `performance-check` should exist in `.claude/skills` first. I see only `accessibility-audit` in this branch, so add `performance-check` before merging.

**On loading behavior: a note.** The main conversation loads skills on demand. Skills named in a subagent's `skills` field behave differently: their full content is loaded when the subagent starts. Each time we delegate to this reviewer, it has both skills loaded and applies them to the review.

**On the backend reviewer: suggestion.** That agent already has a markdown file, so it needs no new subagent. Adding a `skills` field to the existing file is enough.